**Sample `oidc` block for Microsoft Entra with a certificate on the Claude apps gateway?**

Put this in `gateway.yaml`, filling in your tenant ID and application ID:

```yaml
oidc:
  issuer: https://login.microsoftonline.com/<tenant-id>/v2.0
  client_id: <application-id>
  token_endpoint_auth_method: private_key_jwt
  client_assertion:
    private_key_pem: ${file:/etc/gateway/idp-client.key}
    certificate_pem: ${file:/etc/gateway/idp-client.crt}
```

The `client_assertion` block hands the Claude apps gateway its private key and certificate, and `${file:...}` loads the contents of each file at boot. `client_secret` is deliberately missing, since the gateway won't start if one is set alongside `private_key_jwt`. Upload the certificate, never the key, to the gateway's app registration in Entra. The gateway server needs Claude Code v2.1.284 or later.